**Which role do tool results use in an async tool conversation?**

They use `user`. When a loop for Claude async tools reports tool output to the Messages API, it sends a `user` message carrying a list of `tool_result` blocks, while Claude's own content blocks are saved with the `assistant` role. In Anthropic's Python tutorial the opening prompt, "Run the tests of the api package and tell me what failed.", is also a `user` message and is the only entry at the start. The two later shapes are written by these lines, and all three kinds live in one list named `messages`:

```python
messages.append({"role": "assistant", "content": content})
messages.append({"role": "user", "content": list(last_results.values())})
```